**I'm new to all this and I know I'll get stuck sooner or later. If I want an actual person at AI School by MakeBox to look at my question, which part of the Claude plugin deals with that?**

That is the job of `mentor-requests`, one of the components of the AI School by MakeBox plugin in the Claude marketplace. It covers the life of a request to the school's teacher: preparing it, opening it, following it up and closing it. The listing says to use it when the learner wants to put a question to the human teacher, check for replies, or add details to a request. So the same component serves your first question and the later back-and-forth.